# Design note: pairing chat messages with responses in the TypeScript Agent SDK

**Context.** A chat product runs each conversation as one Agent SDK session with streaming input, the mode that keeps the session open for several messages. Users can type at any moment, including while Claude is answering, and they can press a stop button.

**Input path.** The interface and the SDK meet at a queue with three parts. `pushMessage()` is called by the input handler once per user message. `closeInput()` is called when the user closes the chat. `userMessages()` is the async generator that reads the queue, and it is what `query()` receives as its `prompt`.

**One message doesn't always mean one response.** Messages pushed while a response is in progress can end up sharing a response. The design therefore avoids pairing messages and responses by counting them. Where the application needs to choose when Claude reads a message pushed mid-response, it sets the `priority` field on that message.

**Matching.** Claude ends each response with a result message. Every outgoing message is given a `uuid`, and the application reads `user_message_uuids` on each result to learn which messages that response answered. A chat bubble is marked as answered when a result identifies its message this way.

**Stopping.** The stop button calls `interrupt()` on the `Query` object returned by `query()`, which halts the current response and leaves the session open. An interrupt doesn't drop input that is already sent. Messages that went out before it and that Claude hadn't yet read still reach Claude after the interrupted response ends. Their bubbles stay in a waiting state until a later result accounts for them.